**Q: I set a `budget` on my Claude Managed Agents scheduled deployment, so its total spend across all runs can never pass that amount. Correct?**

That is mistaken. Spend caps in Claude Managed Agents are per session, not per agent. A session's `budget` is a hard cap on that one session's list cost. A scheduled deployment starts a new session each time its cron schedule fires, and it applies its `budget` to every run separately. The amount is in cents, so "500" means $5, and a deployment with that budget allows up to $5 on each run. No cumulative cap exists per agent or per deployment. The organization and workspace spend limits that you set in the Console still apply on top of these per-session budgets.